**What's the difference between switching off risk detection in the console and disabling it on the server, for self-hosted Claude Managed Agents?**

The console option stops the checks that review agent sessions. Click **More actions** and then **Turn off risk detection**.

Turning the feature off on the server too is a further step, done in the settings file. Set `serve: false` under `risk_detection`, and then apply the change:

```yaml
risk_detection:
  serve: false
```

Two cautions apply to the server step. Resume any paused agents that you want to run again first, since the console can't resume them afterward. On Docker Compose, a `CMA_RISK_DETECTION__SERVE` line in `.env` overrides the file, so delete it and follow the Docker Compose restart step.